**Upgrade: moving off the starting model**

An upgrade, in Claude API preserved thinking, continues a conversation on a different model from the one it started on, such as replaying Claude Opus 5's `thinking` blocks to Claude Fable 5.1. It is one of the situations that involve the model check, the test of whether the new model reads blocks from the producing model. As of 2026-09-03, an upgrade does not fail the request: it returns 200 in both the `"error"` and `"drop_block"` modes of `prefix_mismatch_behavior`.